**Q: Quick one: JSON shape for caching a long system prompt reused across thousands of Claude API calls?**

Send `system` as an array of text blocks, and attach `cache_control` to the last block:

```json
"system": [
  {"type": "text", "text": "<large shared prompt>", "cache_control": {"type": "ephemeral"}}
]
```

That marker is a prompt-caching breakpoint, and the cache key covers the rendered prompt up to it. If you split the prompt over several text blocks, the final one carries the marker. Any tools in the request render before `system`, so the same marker caches them along with the system prompt. Keep the shared text byte-identical between calls, since a single differing byte before the breakpoint, such as a timestamp, invalidates it.